**Getting a context breakdown as data instead of text**

Marcus builds an internal chat tool for a logistics team and wants a panel showing how full the conversation is. His first attempt uses regular expressions on the printed `/context` report, and he doesn't trust them.

The TypeScript Agent SDK offers the same report in structured form. The `SDKContextUsage` type is carried as `context_usage` on the `SDKAssistantMessage` that delivers a `/context` result. Marcus reads that field and works with typed values such as `total_tokens`, `raw_max_tokens` and `percentage`:

```typescript
import type { SDKContextUsage } from "@anthropic-ai/claude-agent-sdk";

function summarize(usage: SDKContextUsage): string {
  return `${usage.total_tokens} of ${usage.raw_max_tokens} tokens (${usage.percentage}%)`;
}
```

Agent SDK v0.3.232 and later export the type, so the import above needs one of those releases.